**What is `cma-server sched` for?**

*Saw it in a teammate's restore notes for self-hosted Claude Managed Agents with no explanation.*

It lets you list dynamic workflow runs and end them while no server is running. That matters when the backup you're restoring was taken on 0.20.0 or later. The server resumes every dynamic workflow run that was open at the time of the backup, and a resumed run can repeat actions it already performed. Before you start the server, end any run that must not continue.

The documentation shipped in the new release's archive shows how to list and end runs with it. If you're restoring without changing releases, "new" means the release you run. With a backup from before 0.20.0, skip this step.